**Am I right that Claude pauses for my approval after the dependency-map step of the Claude Code Migration Kit, instead of rolling on to the next step?**

You are. The prompt `prompts/01-dependency-map.md` ends with Claude stopping, and nothing downstream gets built until you sign off. At that point Claude shows you the counts, the file paths and the cycle list at both granularities, meaning the file level and the crate, package or module level. It does not show the whole map. The report closes with an estimated duration for the next step, the gap inventory. That estimate is given in wall-clock minutes and active-attention minutes, and it is derived from the counts just gathered.